A game studio has artists on Macs, programmers on Windows and build engineers on Linux. Its tools administrator keeps three near-identical configurations, because the asset-catalog MCP server starts with a different command on each system.

In a third-party (3P) deployment of Claude Desktop, one configuration can cover all three. Version v4.29.0 (2026-10-27) added `platformOverrides` to `managedMcpServers` entries, which describe the MCP servers an administrator provides. It is accepted on local, remote and web search entries. Under `platformOverrides`, the administrator gives the server a different command, arguments, environment or helper for Windows, macOS and Linux.

A mistake is not confined to one system. An invalid value under any one platform drops the server on every device, so a bad Linux value would also remove the asset catalog from the artists' Macs.